The Claude Pro plan has usage limits, and the number of messages a subscriber can send varies. One factor is message length, which counts the length of any attached files. The length of the current conversation is another. The model or feature being used also affects how many messages fit within the plan's limits.